**Side by side: the longest and shortest model lists for programmatic tool calling**

Among the four platforms that offer programmatic tool calling (Claude running code in a code execution container that calls your tools), the Claude API lists the most models and Claude Platform on AWS lists the fewest. Both serve the feature through the Messages API.

| Family | Claude API | Claude Platform on AWS |
| --- | --- | --- |
| Fable | 5.2, 5.1, 5 | Same three |
| Mythos | 5.2, 5.1, 5, Preview | None |
| Opus | 5.6, 5.5, 5, 4.8, 4.7, 4.6, 4.5 | Same seven |
| Sonnet | 5.6, 5.5, 5, 4.6 | Same four |
| Haiku | 5.5 | 5.5 |

The Mythos row is the whole difference. A developer who works on Claude Platform on AWS therefore selects from the listed Fable, Opus and Sonnet models or takes Claude Haiku 5.5. The other two platforms sit between these columns: Claude Models on Google Cloud (Anthropic managed) and Microsoft Foundry (hosted on Anthropic) each list three Mythos models, namely 5.2, 5.1 and 5.

The low end of each row is just as useful to remember. Opus support reaches down to Claude Opus 4.5, Sonnet support stops at Claude Sonnet 4.6, and the only Haiku entry is Claude Haiku 5.5. Those floors are identical on all four supported platforms, so switching platforms does not add an older Opus, Sonnet or Haiku model.

Claude Haiku 4.5 deserves a warning. It accepts `code_execution_20260120` and later versions of the code execution tool, which programmatic tool calling requires, yet it doesn't support programmatic tool calling.